**Cache writes jump every time the conversation is summarized**

*Q: Coding agent with a long set of system instructions. Each automatic summary seems to trigger a much bigger cache write than the summary alone would explain. What else is being written?*

Most likely your system prompt. Every threshold compaction in the Claude Messages API (beta `compact-2026-01-12`) produces a new summary, and that new content has to be written to the prompt cache. Unless you have an extra breakpoint, this also invalidates the cached system prompt, which then gets cached again along with the summary. Add `"cache_control": {"type": "ephemeral"}` at the end of the system prompt. Its cache entry then stays valid and is read from cache across repeated compactions, and the summary is the only new entry written.